**devexpress-xaf-business-model**

`devexpress-xaf-business-model` is a skill for designing XAF business model classes with EF Core or XPO. It ships in Dx Xaf, the Claude marketplace plugin for DevExpress XAF (eXpressApp Framework). The description says to use it when creating persistent classes, when defining entity relationships (one-to-many, many-to-many, aggregated), and when applying data annotations.